Some tools on Claude Platform spare the developer from writing a schema but not from running the tool. Anthropic has already published the schema and trained Claude on it, yet the application's own code carries out each call. For bash, the application runs the shell. For memory, the developer provides the storage. Tools with this split are called client tools. In shape they match a custom tool, and they differ from server tools, where Anthropic handles execution.